A desktop support technician is mapping what lives on staff laptops and cannot find where past Claude conversations are saved. Her fleet mixes three operating systems, and some staff also write software with Claude.

Claude Desktop on Claude for Government keeps conversation content in its application data directory, whose path depends on the platform:

```
Windows: %LOCALAPPDATA%\Claude-3p
macOS:   ~/Library/Application Support/Claude-3p
Linux:   ~/.config/Claude-3p
```

The developers need a second location on her list. Code, the software development mode of Claude Desktop, does not put its session transcripts in that directory. They live in Claude Code's own folder in the user's home directory:

```
~/.claude/projects
```

Claude Desktop does not encrypt the files in either location itself, so their protection at rest depends on the workstation's full-disk encryption.